**Streaming tool input from the Claude Messages API by hand: which events, and what do I do on each?**

Three events matter, one step each:

1. When `content_block_start` arrives with `type: "tool_use"`, create an empty buffer: `input_json = ""`.
2. Every time a `content_block_delta` has `type: "input_json_delta"`, add its fragment: `input_json += event.delta.partial_json`.
3. When `content_block_stop` arrives, parse the buffer.

These steps hold for standard tool-use streaming and for fine-grained tool streaming, the mode enabled by `eager_input_streaming: true` on a user-defined tool. In fine-grained mode the server doesn't validate fragments before sending them, so guard step 3 against invalid JSON.